Issuing a new server API key after an engineer departs leaves some of their work running in self-hosted Claude Managed Agents. Any scheduled deployment, meaning an agent started at set times, that was created with the old key continues its runs with an administrator's access. To review those deployments, list them by creator and give `server` as the subject in `created_by_ids[]`, including both required betas, `managed-agents-2026-04-01` and `self-hosted-2026-12-01`.